**Languages for dictation on Claude Mobile**

*Is spoken input English-only?*

No. Dictation (speech-to-text prompts) in Claude for iOS and Android supports English plus these languages in beta: Amharic, Arabic, Armenian, Assamese, Belarusian, Bengali, Bosnian, Bulgarian, Cantonese, Catalan, Chinese (Mandarin), Croatian, Czech, Danish, Dutch, Estonian, Finnish, French, Galician, German, Greek, Gujarati, Hebrew, Hindi, Hungarian, Indonesian, Italian, Japanese, Kannada, Kazakh, Korean, Latvian, Lithuanian, Macedonian, Malay, Malayalam, Marathi, Norwegian, Persian, Polish, Portuguese, Punjabi, Romanian, Russian, Serbian, Slovak, Slovenian, Spanish, Swahili, Swedish, Tagalog, Tamil, Telugu, Thai, Turkish, Ukrainian, Urdu, Uzbek, and Vietnamese.